**Length, breakpoints and delimiters in Claude's output**

A developer working with Claude on Amazon Bedrock might need to limit how long a reply runs, to end structured output at a natural breakpoint, or to keep Claude from writing beyond a specific marker or delimiter. One mechanism serves all three needs: a list of strings sent with the request, any of which halts generation immediately when it appears. Claude Academy's Claude with Amazon Bedrock course presents this mechanism under the name stop sequences.